**Q: If our platform doesn't offer a feature at all, can I leave it out of the Claude API cost report? It was never a real option.**

Include it. The "Levers skipped" part of a Claude API cost-optimization report covers every cost lever you passed over, and that includes any dropped for platform availability. Each entry gives its reason.

The purpose is to spare later readers from arguing the same choices again. Someone who picks up the report and sees no mention of a lever cannot tell whether you rejected it or missed it. An availability entry sits beside the other kinds of skip, for example tool search left out because the tool schemas are under roughly 10K tokens, or the Batch API left out because a user is waiting on the response.